A request that relies on secret substitution in Claude Managed Agents (beta) will not succeed when its domain is covered by the vault credential but not by the environment, or the reverse. Both levels have to include it, and each can do so with `unrestricted` networking or an explicit entry in `allowed_hosts`. The environment governs whether the agent can reach the domain, whereas the question of which requests carry the secret is settled by the credential's `networking.allowed_hosts`.